What to cut from the history depends on why a Claude message thread (beta server-side conversation, header `message-threads-2026-08-12`) had to be restarted. If Claude refused, the turn that prompted the refusal is dropped or rephrased. If the loop uses a schema or strict tools and the output never conformed, the response is what gets dropped. In both situations you send `"thread": {"type": "create"}` with the edited conversation instead of continuing. Check `stop_reason` to tell them apart: the first case reports `"refusal"`, the second `"schema_enforcement_failed"`.